**Audio, video and share compared in the Zoom Video SDK for Linux**

The Zoom Video SDK for Linux treats audio, video and share (screen sharing content) as three kinds of media, with largely parallel classes.

| Role | Audio | Video | Share |
|---|---|---|---|
| Injection | `IZoomVideoSDKVirtualAudioMic` | `IZoomVideoSDKVideoSource` | `IZoomVideoSDKShareSource` |
| Preprocessing | none listed | `IZoomVideoSDKVideoSourcePreProcessor` | `IZoomVideoSDKSharePreprocessor` |
| Raw data sender | `IZoomVideoSDKAudioSender` | `IZoomVideoSDKVideoSender` | `IZoomVideoSDKShareSender` |
| Settings | `IZoomVideoSDKAudioSettingHelper` | `IZoomVideoSDKVideoSettingHelper` | `IZoomVideoSDKShareSettingHelper` |

The two preprocessing names are capitalized differently: `PreProcessor` for video and `Preprocessor` for share.

Video and share have three classes in common. Both use `IZoomVideoSDKRawDataPipe` as their raw data pipe, `IZoomVideoSDKRawDataPipeDelegate` as their raw data sink, and `IZoomVideoSDKCanvas` as their canvas.

Audio has extras of its own. `IZoomVideoSDKVirtualAudioSpeaker` is a virtual speaker for headless use, `IZoomVideoSDKTestAudioDeviceHelper` is for audio device testing, and the microphone and speaker devices are `IZoomVideoSDKMicDevice` and `IZoomVideoSDKSpeakerDevice`. The remaining device classes are `IZoomVideoSDKCameraDevice` for a camera and `IVirtualBackgroundItem` for a virtual background item.

Share adds an audio pair, `IZoomVideoSDKShareAudioSender` and `IZoomVideoSDKShareAudioSource`, both grouped with the senders. It also has `IZoomVideoSDKShareAction`, the share action class, which sits in the canvas and actions category beside `IZoomVideoSDKCanvas` and the monitor list builder `IMonitorListBuilder`.